**Q: Who deletes the old messages after Claude compacts a conversation, my code or the API?**

That depends on which kind of compaction you use, because the two arrange things in opposite ways.

With on-demand compaction (beta header `compact-2026-09-04`, parameter `compaction: {"type": "summarize"}`), deletion is your job. The `compaction` block goes first in `messages`, and your application removes the messages it summarizes. Leftovers ahead of the block trigger a 400 `compaction_block_misplaced`, while leftovers behind it are sent to Claude again.

With threshold compaction, the block comes after the messages it summarizes, and the API drops those messages for you. History-handling code written for one style will therefore put the block in the wrong spot for the other.